A geologist at a remote mining office sees a download error in Claude Desktop on his Ubuntu laptop. He is puzzled, because his IT contractor installed the version that carries its components with it, and the office firewall blocks `downloads.claude.ai` on purpose.

The laptop has the offline package of Claude Desktop on third-party (3P) for Linux, and a download error there can be the sign of a damaged file. If a file in the package is damaged and `disableAutoUpdates` isn't set, the app first tries to download a replacement from `downloads.claude.ai`. When the network blocks that host, the app shows a download error instead of a message about damaged files.

The fix is the same reinstall as for any damaged file. The contractor runs this with the `.deb` of the installed version, then restarts the app:

```bash
sudo apt install --reinstall ./claude-desktop-offline.deb
```